**Q: I validated my plugin already. When I press Submit for review, does Anthropic's directory just reuse that result?**

No, it scans afresh. When you select **Submit for review** in the developer portal at claude.ai/directory/manage, Anthropic's directory scans the newest commit on the tracked branch or tag, meaning the branch or tag the directory follows for new versions (the repository's default branch if you left that field empty). Every scan does two things: it validates the plugin against the directory's rules again, and it runs a security scan. A validation result applies to a single commit, so if you push to the branch after validating, validate again before you continue to submission.